A knowledge manager at a law firm keeps the firm's documents in iManage, where they are already governed, and a partner has asked whether Claude can work with that material. She wants to know if there is a ready-made way to link the two before she proposes anything.

The Claude marketplace has an entry for this purpose. It is called iManage Work, it sits at claude.com/marketplace/plugins/imanage, and it carries the tagline "Governed knowledge. AI ready." According to the listing, the iManage Work Connector for MCP securely connects governed iManage content to Claude. MCP is the open protocol that the connector is built on. To start, she opens the marketplace page and uses its "Add to Claude" link, which opens in a new tab.